# Pre-launch checklist: structured outputs on a Claude 4.x model

Structured outputs let a request carry a JSON schema that Claude's response then follows. A team shipping this feature on a Claude 4.x model can confirm three things before release.

## 1. The pinned model supports the feature

Compare the model in your configuration with the 4.x models that work with structured outputs:

| Line | Supported 4.x models |
|---|---|
| Haiku | `claude-haiku-4-5-20251001` |
| Sonnet | `claude-sonnet-4-6` |
| Opus | `claude-opus-4-5-20251101`, `claude-opus-4-6`, `claude-opus-4-7`, `claude-opus-4-8` |

Two of these six identifiers end in a date: the Haiku 4.5 and Opus 4.5 entries.

## 2. The hosting platform offers it

Seven platforms list structured outputs as stable. Tick the one you deploy on.

- [ ] Claude API
- [ ] Amazon Bedrock
- [ ] Amazon Bedrock (bedrock-runtime)
- [ ] Claude Platform on AWS
- [ ] Claude Models on Google Cloud (Anthropic managed)
- [ ] Claude Models on Google Cloud (Google managed)
- [ ] Microsoft Foundry

## 3. The release notes describe retention accurately

The feature's eligibility for zero data retention (ZDR) is qualified, so a bare "nothing is kept" overstates it. An accurate description has these parts:

- [ ] Prompts are not stored, and Claude's outputs are not stored either.
- [ ] The JSON schema alone is cached, for at most 24 hours since it was last used.
- [ ] Covered Models are subject to restrictions.
- [ ] The same terms hold for any tool marked `strict: true` (strict tool use).